**Three AWS names, one of them with agent tracing**

*I see Amazon Bedrock, Amazon Bedrock (bedrock-runtime) and Claude Platform on AWS. I want to debug slow Managed Agents turns in our observability tool. Which name am I looking for?*

Claude Platform on AWS. Of those three, it alone lists Managed Agents under OpenTelemetry support, alongside the Messages API, with both available on all models. A Managed Agents session has a turn span for each agent turn, where a span is one step in a trace, and that's what you'd inspect for slow turns. Amazon Bedrock and Amazon Bedrock (bedrock-runtime) each list only the Messages API, also on all models, so switching between those two doesn't add a Managed Agents entry.